Two secrets have to reach the container behind a 3D-printing shop's order-checking agent: a string and a key file. Both were noted in `.env`, and the server sees neither.

On the Compose stack of self-hosted Claude Managed Agents, the server container receives only variables named in the `environment:` list of the `cma-server` service in `docker-compose.yml`. For the string, add its name to that list and keep its value in `.env`.

The file needs a mount. Place it beside `docker-compose.yml` and add a line to the `x-server-mounts` list:

```yaml
- ./gcp-key.json:/etc/cma-server/gcp-key.json:ro
```

The path after the first colon, `/etc/cma-server/gcp-key.json`, is the location inside the container. Use it as the variable's value in `.env`, or as the value of the setting that names the file. Then run `docker compose up -d`, since a restart doesn't reread `.env`.